Every change logged, along with the person who requested it: that is the record kept when Claude edits something in a team's tools from a channel in a workspace such as Slack. Claude does this work from accounts of its own. Besides making updates, it drafts whole documents, flags issues, answers questions and pulls information together from several sources. These abilities belong to Claude Tag, for Team and Enterprise accounts.